A developer portal's help widget keeps highlighting two paragraphs when Claude's quote contains only one. The developer saw the numbers 1 and 2 in the citation and assumed both named cited paragraphs.

Those numbers describe a single block. In the Claude Messages API, a citation of a `search_result` content block (your own content, split into text blocks in a `content` array) uses a 0-based `start_block_index` and an exclusive `end_block_index`. A citation of only the second text block therefore looks like this:

```json
{
  "type": "search_result_location",
  "cited_text": "Rate Limits: The API allows 1000 requests per hour per key.",
  "source": "https://docs.company.com/api-guide",
  "title": "API Documentation",
  "search_result_index": 0,
  "start_block_index": 1,
  "end_block_index": 2
}
```

Index 1 is the second block, and the range stops before index 2. The `cited_text` value is that one block's text. The widget should highlight from the start index up to, but not including, the end index.